The notice that follows `workflow_run.status_ended` in Claude Managed Agents (beta) is called the ending notice. The server sends it to the agent once a dynamic workflow run has ended, and the agent takes a turn on it. It isn't an event on any stream, so a client shouldn't wait for an `agent.thread_message_received` from the run. Results of individual threads are hidden in a similar way, since no event records what a run's thread returned to the workflow.